**`Bash` tool input (Python Agent SDK)**

`Bash` is the built-in Claude Code tool that executes commands. Its input has one required key, `command`, the string to execute. Three keys are optional: `timeout`, given in milliseconds; `description`, a clear and concise summary of 5 to 10 words; and `run_in_background`, a boolean that sends the command to the background when true. The Python Agent SDK doesn't export this shape as a type, but it is the structure found in messages.

```python
{
    "command": str,
    "timeout": int | None,
    "description": str | None,
    "run_in_background": bool | None,
}
```